Health information that identifies an individual can travel through a Claude API exchange in more places than the prompt text. It can be in what Claude writes back, in an attached PDF or image, and in a file's name or other metadata associated with the message content. Anthropic's HIPAA readiness guidelines name these as the typical locations of protected health information (PHI), the term for any individually identifiable health information.